Before BigQuery data goes into a Google Data Studio report, someone may want to audit IAM and get an estimate of what the queries will cost. The Data Studio Skills - Automations.app plugin in the Claude marketplace has a skill that does both checks ahead of use, and that plans the scoped table, view, or custom query itself. That skill is named `data-studio-bigquery-source`.